How many turns lose their reasoning only because a different model answered? A developer of a subtitle-translation assistant wants that number, and has been trying to count it by hand from logs of chats that move between Claude models.

The tooling in the `preserved-thinking-migration` workflow already separates it out. A model-routing drop happens when the Claude API leaves out a `thinking` block that the current model cannot read. A prefix break happens when content before a block was edited.

The probe prints routing drops as `model_drops=N` per turn and `model_drop_turns` per conversation, apart from the prefix-break count. The diff script, `prefix_diff.py`, marks the pair of requests where the `model` field changed with this line:

```
model_switch=A->B
```

It never prints the model change as a MISMATCH, because the `model` field is not part of the conversation record.